**Checking or changing a Zoom Contact Center queue's operating hours**

One path covers both reading and editing the operating hours of a specific queue: `/contact_center/queues/{queueId}/operating_hours`. Send GET to retrieve the hours, or PATCH to update them. The Zoom plugin's Contact Center reference in anthropics/knowledge-work-plugins places these two calls under the Queues tag rather than the Operating Hours tag, and gives their operation IDs as `getAQueueOperatingHours` for the read and `QueueOperatingHoursUpdate` for the change.